A hospital operations manager wonders why, if doctors already know many heart failure patients could be on better drug regimens, nobody simply checks them all. Dr. Peter McCaffrey, Chief Digital and AI Officer at the University of Texas Medical Branch (UTMB), answered that when commenting on results from Qualified Health's platform, built with Claude Sonnet 4.5.

"It's well known that many patients with heart failure can benefit from improved pharmacologic management but examining this adherence and medication practice across a population just isn't feasible; we don't have the clinician bandwidth for that," he said. The obstacle is staff time. The platform pre-screens the population and hands cardiologists patients to review, and McCaffrey called its heart failure findings "a great example of AI actively augmenting the clinical workforce."